**Resend the same request, soon, with the beta**

In a language-practice app, a refused message gets "softened": the code rewords the learner's question, waits until the learner reopens the lesson, and sends it to some other Claude model. The developer now wants these second attempts to skip the cost of caching the lesson history again.

Fallback credit on the Messages API offers that saving, but the current flow breaks its conditions. The retry must be the same request, so the rewording has to go. It must be sent within 5 minutes of the refusal, so it can't wait for the learner to come back later. The target has to be a permitted fallback model.

The feature is in beta, so `fallback-credit-2026-07-01` belongs on the original request as well as the retry. The retry then passes the token from `stop_details.fallback_credit_token` as `fallback_credit_token`, when the refusal supplies one.